**The first click on a column header in the build-dashboard table sorts ascending, like A to Z, doesn't it?**

No, a newly clicked column sorts descending first. In the sortable table of the build-dashboard skill, which ships in the data plugin of Anthropic's anthropics/knowledge-work-plugins repository, each header cell is styled `cursor:pointer` and calls the global `window.sortTable(field)` when clicked. That function picks the direction like this:

```javascript
if (sortCol === field) {
    sortDir = sortDir === 'asc' ? 'desc' : 'asc';
} else {
    sortCol = field;
    sortDir = 'desc';
}
```

Clicking the column that is already sorted flips it between `'asc'` and `'desc'`, so ascending order takes a second click. The active column's header carries an arrow showing the current direction: ▲ for ascending and ▼ for descending.